**Q: Mail.Read vs Mail.ReadBasic vs Mail.Read.Shared: why does Claude's Microsoft 365 connector ask for all three?**

Each of these Outlook permissions has its own purpose. `Mail.Read` lets Claude read email messages. `Mail.ReadBasic` covers email metadata: the sender, subject, and date. `Mail.Read.Shared` covers emails in mailboxes the user has access to, which is how users can search shared mailboxes where they hold delegate access in Microsoft 365.

These three are part of a longer list of email permissions that the connector requests during authentication. They are delegated, so Claude reads only mail that the signed-in user is already permitted to view. Sending email is separate and works only if write tools are enabled.